In a test run of a warehouse inventory bot, the tool dispatcher throws "unknown tool" on the second turn. No background job has started yet, but Claude's response contains a call named `wait`.

The bot uses async tools on the Claude API and declared the wait tool (`"type": "wait_20261101"`), which lets Claude wait for a slow tool's result. Once that tool is in `tools`, Claude can call `wait` in any response, whether or not a call is running. The application must answer these calls. With nothing running, it answers without delay, in Anthropic's recommended wording:

```json
{ "type": "tool_result", "tool_use_id": "toolu_02", "content": "No call is running." }
```

The wait tool also counts as one of the request's tools for forced tool use. Where forced tool use is allowed, a `tool_choice` of `any` can land on `wait`, and a `tool_choice` of `tool` can name it.